Hiroshi's server can already handle single records. His product manager now asks for three more things: a way to look records up by criteria, a way for clients to ask what the server supports, and a way to send many operations at once.

The fhir-developer skill in Anthropic's Claude for Healthcare plugin assigns a FHIR endpoint to each:

```
GET    /[ResourceType]?param=value  # Search (returns Bundle)
GET    /metadata                    # CapabilityStatement
POST   /                            # Bundle transaction/batch
```

Search is a GET on the resource type with query parameters, and the result is a Bundle resource with `type: "searchset"`. A GET on `/metadata` returns the CapabilityStatement. A POST to the root path `/` submits a Bundle as a transaction or a batch. Hiroshi adds the three routes and checks that search responses set the Bundle's `type` to `searchset`.